**Which scopes get registered with dynamic client registration?**

*I figured that whatever I type into Requested scopes is what Claude registers for the client. We use dynamic client registration with Tunnel OAuth configuration on a Claude Enterprise MCP tunnel.*

The registered scopes come from the MCP server, not from that field. Claude first looks at the scopes named in the MCP server's `401` response and registers those. When the `401` names none, Claude falls back to `scopes_supported` in the server's protected-resource document, `/.well-known/oauth-protected-resource`.

Your **Requested scopes** entry must fit inside that registered set: every scope you type has to be one of them. If you need a scope that isn't there, switch to your own OAuth client, and leave the registration endpoint field blank.